**Q: Is `ANTHROPIC_API_KEY` the only place the Claude Python client looks? I already ran `ant auth login` and hoped that would be enough.**

It isn't the only place, and your login can serve. The Anthropic Python SDK client can resolve credentials for the Claude API from any of three places:

- the `ANTHROPIC_API_KEY` environment variable
- the `ANTHROPIC_AUTH_TOKEN` environment variable
- a profile from the `ant auth login` command

With one of these in place, you write no credentials in code and construct the client without arguments:

```python
import anthropic

client = anthropic.Anthropic()
```

This no-argument form is also the preferred setup for local development, where hardcoding a key is discouraged.